# Questions and answers: the External Storage attach request

These answers cover the Admin API request that attaches External Storage, your own bucket, to a workspace under Enterprise Frontier Safeguards (EFS, in beta). The request can name a bucket in `safeguards_storage` and in `transcripts_storage`.

**Why does attach say `inference_data_privacy` isn't a valid field?**
The beta header is missing. Detach reports the same thing without it. If the header is present and your organization has EFS access, contact your Anthropic account team.

**My `transcripts_storage` bucket was refused. Was `safeguards_storage` attached anyway?**
No. The response is a 400, and a failed check leaves everything as it was, including a `safeguards_storage` sent alongside.

**The code is `storage_verification_failed` and the only failed check is `transcripts_support`. Should I resend?**
That depends on the cloud. On Amazon S3, another attempt doesn't help, and the object's `message` tells you why. On Google Cloud Storage, carry out what the `message` says and then resend.

**What about `already_registered`?**
For `transcripts_storage`, contact your Anthropic account team. For `safeguards_storage` on S3, use the activation fix: if another organization has used the AWS account, check that you deployed this bucket's setup file and activate again, and otherwise, or if that fails, register a new bucket name with its own key and roles. With fixed role names, the failure can also mean another organization has used the AWS account.

**The error says storage can't be attached for transcripts yet. What now?**
This one also goes to your Anthropic account team. For any other check on `transcripts_storage`, fix what its `message` describes and send the request again.

**What does `approval_required` refer to?**
It relates to getting Anthropic's approval to turn off Anthropic Human Review.